A backend developer has been asked to estimate how painful it will be to add Claude to an existing product, and he would like to hear from an engineer who has done it. Maggie Williams, a software engineer at the sales outreach platform Clay, gave her account in Anthropic's case study. She found integrating Claude into Clay's product suite straightforward. On performance, she said, "Claude's creative ability and speed outperform a lot of the other models we're looking at." She also noted that Anthropic's error messaging was helpful when she was debugging Claude during the implementation. These are one engineer's observations about Clay's own integration.